# Briefing: Output Shortcuts That k12-lesson-plan-creation Rules Out

Anthropic's `k12-lesson-plan-creation` skill creates a lesson plan, student-facing materials and an observation template for K-12 teachers. Its instructions for the output step close off several shortcuts.

**Reading the requirements partially or late.** `references/output.md` is to be read in full before anything else in the step. It contains the hard requirements that apply to every document's content, namely brevity, everything matches, reading level and workload, sentence supports, and integrity.

**Staying quiet about what is missing.** Some lessons have no student page, an oral lesson for example, and Claude is told to say so plainly. If making the documents fails entirely, Claude must tell the teacher and must not silently fall back to chat.

**Dropping the satisfaction question.** The instruction reads "Do not skip the ask." The closing message asks whether the teacher is satisfied with every artifact produced, such as the plan, the student materials and the template, or wants changes.

**Making an empty offer.** The phrase "let me know if you want changes" is labeled a non-offer. In its place the skill requires 3–4 specific, high-leverage options for iteration, fitted to the subject and topic. A 3–5 ELA reading comprehension lesson might come with offers of more scaffolds for English learners, differentiation by proficiency level, or adaptation to the teacher's state standards.

**Leaving old wording behind.** According to the skill, stale prose is the most common consistency failure. After a change to the context, a number or a task, Claude is to run a consistency sweep: re-read all of the documents and update every sentence that mentions the old context, names or numbers, until the replaced content appears nowhere.